# Splitting an entry bundle into leaves in Python

An entry bundle is the file in which the Access Transparency transparency log (beta, Compliance API) serves its actual entries. The request is `GET /v1/compliance/transparency_log/tile/entries/{index}`, and the body is `application/octet-stream`. It consists of consecutive leaf entries, each preceded by its length as a big-endian `uint16`, following the C2SP tlog-tiles specification.

```python
def split_bundle(body: bytes) -> list[bytes]:
    entries, pos = [], 0
    while pos < len(body):
        size = int.from_bytes(body[pos:pos + 2], "big")
        pos += 2
        entries.append(body[pos:pos + size])
        pos += size
    return entries
```

Suppose a body starts with the bytes `0x01 0x2C`. Read as big-endian, that is 300, so the next 300 bytes are the first entry and the following two bytes give the second entry's length.

Each entry is one schema-version byte followed by canonical JSON. This is event plaintext, the canonical bytes of an Access Transparency event, and for that reason the whole transparency log surface requires the Activity Feed's scope. Searching an entry for `transparency_log_leaf_index` finds nothing. The feed serves that integer on the event, but it is assigned at append time and is not a leaf field.

Bundles share addressing, partial form, caching and errors with hash tiles, the log's files of SHA-256 hashes:

| Situation | Response |
| --- | --- |
| Full bundle | Immutable, `Cache-Control: private, max-age=604800, immutable` |
| Partial bundle (`.p/{width}` suffix) | Superseded as the tree grows, `Cache-Control: private, no-store` |
| Malformed index or partial width | `400` |
| Position past the current tree size | `404` |

On the hash tile route, a malformed `level` also returns `400`.